**Screen sharing on a call falls outside one organization control in Claude Duet**

When a member shares their screen during a call in Claude Duet for Mac, one of the organization's controls isn't in effect for that sharing. The control is the App access list. In every other case, the App access list that an organization already has covers Claude Duet too. Admins of Team organizations, and of Enterprise organizations in the app's private beta, should therefore read the list as applying to Claude Duet with that single gap.